The ip-legal `cease-desist` skill in Anthropic's claude-for-legal repository recommends filing both a platform takedown and a cease-and-desist letter (C&D) when infringing conduct is marketplace-based. It says a marketplace takedown often resolves in days, while a C&D gives the infringer time to sell through inventory while negotiating. The C&D then covers off-platform conduct that the platform report cannot reach: a DTC site, wholesale, social and physical retail. The pre-send brief records whether the parallel takedown has been filed, is queued, or is declined, and why.